Priyanka builds a Mac app for a tutoring company. Students need to enter video lessons from inside the app, and tutors need to open those lessons, and she wants to know whether these are one procedure or two.

The Zoom plugin for Claude, kept under `partner-built/zoom-plugin` in Anthropic's knowledge-work-plugins GitHub repository, treats them as two. Its Meeting SDK skill includes a macOS Join/Start Pattern example at `skills/meeting-sdk/macos/examples/join-start-pattern.md`. The example describes a join flow for an attendee, which uses a meeting number and passcode, and a start flow for a host, which uses a host token. It adds three guardrails: keep the SDK secret off the client, validate delegate callbacks under both default and custom UI, and explicitly handle leave and end transitions for cleanup. Priyanka's students follow the join flow, and her tutors follow the start flow.